Devon teaches a programming bootcamp and saves screenshots of forum threads. He wants only the solution code from each one, so he currently extracts all the text and deletes the question and comments by hand.

Claude suits this better than a traditional OCR (optical character recognition) system because its reasoning lets Devon specify exactly what to transcribe. The instruction goes in a text block beside the image. The Claude Cookbook transcription recipe, which uses the Anthropic Python SDK with `claude-opus-5-5`, sent a Stack Overflow screenshot with this block:

```python
{"type": "text", "text": "Transcribe the code in the answer. Only output the code."}
```

Claude returned just the code from the answer:

```python
import os
import base64

image = 'test.jpg'

encoded_string = ""
with open(image, "rb") as image_file:
    encoded_string = base64.b64encode(image_file.read())
file = encoded_string
```

Devon can reuse that prompt for his own screenshots and name whichever part of the page he needs.